The Admin API is Claude Platform's API for organization management. Its scope includes managing members, invites and keys. Developers can use the Admin API through the SDKs and through the CLI. It is also one of the two ways to add a destination for OpenTelemetry API tracing, with the Console being the other.